A consultant scoping a project for an online fitness studio has not settled a basic question: should classes run as regular Zoom meetings placed in the studio's site, or as video sessions with a fully original interface? She is tempted to dive straight into detailed SDK guidance.

In the Zoom plugin for Claude, from Anthropic's knowledge-work-plugins repository, the `build-zoom-video-sdk-app` skill is background reference for fully custom video-session products powered by Zoom's infrastructure. It also says when to start elsewhere: prefer the `plan-zoom-product` skill first when the boundary between the Meeting SDK (which delivers Zoom meetings) and the Video SDK (which delivers custom video sessions) is still unclear. Since the consultant is undecided on exactly that boundary, `plan-zoom-product` comes first. The Video SDK reference becomes the right material once she has chosen a fully custom session.